**Q: Which tools in a Claude API request can I attach example inputs to? Ours has a custom ticket-creation tool, the memory tool, code execution and the browser toolset.**

Two of your four qualify. The property is `input_examples`, which holds example input objects that show Claude how to call a tool. It works on user-defined tools, so the ticket-creation tool is fine. It also works on Anthropic-schema client tools, where Anthropic defines the schema and your application runs the call, and the memory tool is one of those.

Code execution is a server tool, and server tools don't support `input_examples`. `browser_toolset_20260801` is a client toolset that is excluded, as is `computer_toolset_20260801`. The wait tool (`wait_20261101`) is excluded too and returns a 400 error.